# Change review: a Claude apps gateway policy for keeping Claude Desktop sessions

**Proposed change.** A Claude apps gateway supplies settings to Claude Desktop on third-party (3P) through an ordered list of policies. The author wants one group's idle sessions kept. The change appends a new policy after an existing one that also matches the group. Its `desktop` block sets only `sessionRetentionHold`, plus `chatSessionRetentionDays` and `taskSessionRetentionDays` at `3650`.

**Review comments**

1. *Drop the hold.* `sessionRetentionHold` is deprecated, and the app stopped reading it at 12:00 PM Pacific Time on December 17, 2026. Idle sessions it covered are deleted, unrecoverably, under the periods set for those users.
2. *Rename a key.* On a gateway, use `coworkSessionRetentionDays`, the earlier name of `taskSessionRetentionDays`.
3. *Add `codeSessionRetentionDays` at `3650`.* All three keys are needed. For a missing key, the group can get a shorter period from a policy listed later, such as the catch-all.
4. *Move the policy up.* By default, the gateway applies only the first policy that matches a user. This one must match only the group and come before every other policy that matches its members.
5. *Copy the group's other settings in.* Whatever the policy omits comes from the catch-all policy (`match: {}`) by default.

**Related cases.** An existing hold in the catch-all policy also covers users of every policy that omits the key, and the same is true of a hold in the Enterprise Admin Console's organization-wide settings for per-group permission policies. Replace it by setting all three keys to `3650` there and in every policy that sets any of them, without adding or reordering policies. Remove the hold once every covered user's devices have the change. To keep every gateway user's sessions, make the same `3650` changes and keep the catch-all last.